"No error, but no status lines either," reads a bug ticket for a warehouse layout advisor. The developer wanted a one-line progress note while Claude reasons, set the display option, and made an ordinary non-streaming call.

Thinking titles, the brief lines that describe Claude's current work during its reasoning, need three things together on the Messages API. The request must stream, `thinking.display` must be `"titles"`, and the beta header `thinking-display-titles-2026-12-01` must be sent. The ticket's silence comes from the first requirement: when a request doesn't stream, the API treats `"titles"` as `"omitted"`. This Python call to Claude Opus 5.6 meets all three:

```python
client = anthropic.Anthropic()

with client.beta.messages.stream(
    model="claude-opus-5-6",
    max_tokens=16000,
    betas=["thinking-display-titles-2026-12-01"],
    thinking={"type": "adaptive", "display": "titles"},
    messages=[{"role": "user", "content": "Rearrange aisles 4 to 9 for faster picking."}],
) as stream:
    for event in stream:
        match event.type:
            case "thinking":
                print(event.thinking, end="", flush=True)
            case "text":
                print(event.text, end="", flush=True)
```